A data analyst likes chatting with an AI about companies, but what she needs for her own work is rows and columns she can load into a spreadsheet, plus a summary that arrives each week. The Research Desk workshop app, in Anthropic's anthropics/cwc-workshops repository, produces both with Claude Managed Agents.

For the table, each filing analyst, the agent assigned to one ticker, writes a file named `scorecard.json` as a session output. The app's server downloads these files, validates them and tabulates them, and the web console offers a scorecards table with CSV. Downloaded scorecards go in the gitignored `outputs/` directory. For the summary, the weekly desk memo is a scheduled deployment found in the Deployments tab. The README labels the Deployments feature a research preview.